While a helper grinds through a long search of his codebase, a site reliability engineer has another question he wants to ask right now. He doesn't want to wait, and he doesn't want to cancel the search.

In Claude Code, that helper is a subagent, an isolated Claude instance with its own context window. Anthropic's guide says that when a subagent is taking a while, pressing Ctrl+B sends it to the background. The conversation can continue while it runs, so the engineer can ask his question immediately. He doesn't need to fetch the outcome, because results surface automatically when the subagent finishes. To see what is still in progress, he types:

```
/tasks
```

The `/tasks` command shows anything running in the background.